**An old project name that won't go away**

A studio renamed its game from "Harbor" to "Tidewater" weeks ago, yet Claude keeps using the old title in the production channel on Slack. Marek, the producer, is about to type "clean up your memory".

That request would force Claude to guess what is stale. Claude Tag decides for itself what to save about a channel, so Marek's first step is to see what it kept:

```text
@Claude what do you remember about this channel?
```

Having found the offending item, he names it:

```text
@Claude that's outdated — forget the entry about the old project name.
```

Pointing at the specific entry removes the guesswork, because Claude knows exactly which item Marek considers out of date. He can handle any other stale item from the list by naming it in the same way.